**Positive examples as a tool against verbosity**

A positive example is a sample in the prompt that shows Claude Sonnet 5 how to communicate at the right level of concision. When the model displays one particular kind of wordiness, such as over-explaining, developers can add instructions that target it. Among the ways to write those instructions, positive examples tend to be more effective than negative examples or statements of what the model should not do.